The saved file from a bike shop chain's sales report starts with `"total_revenue">` and has no opening tags, so the XML parser rejects it. The developer suspects that Claude cut off the top of the report.

Nothing was lost. The request puts an XML template in the user turn and prefills the `Assistant` turn, meaning it supplies the opening of Claude's answer:

```xml
<report>
    <summary>
        <metric name=
```

Claude's response continues from exactly where the prefill ends and does not repeat the prefilled text, so it begins like this:

```xml
"total_revenue">$842,567.00</metric>
```

The complete report is the prefill followed by the response, so the developer should join the two before parsing.

Combining a template with a prefill works only on models that support prefilling, which excludes Claude 4.6 and later models and Claude Mythos Preview. There, use structured outputs on models that support it, or system prompt instructions.